**Came across `.stopSequences(JsonValue.from("STOP"))` in some Java sample code for Claude. Isn't that parameter supposed to be a list? What is the line doing?**

The documented type is a list, and the mismatch is deliberate. The line illustrates how the Anthropic Java SDK lets you give a documented JSON body parameter a value that isn't documented or that the SDK doesn't support: wrap it in a `JsonValue` (raw JSON) and pass it to the builder method.

```java
MessageCreateParams params = MessageCreateParams.builder()
    .maxTokens(1024L)
    .addUserMessage("Hello, Claude")
    .model(Model.CLAUDE_OPUS_5_6)
    // A string in place of the documented list
    .stopSequences(JsonValue.from("STOP"))
    .build();
```

Don't extend the technique to `model`, `maxTokens`, or a non-null `thinking` value on a Messages request. For those, `create()` and `createStreaming()` throw an `AnthropicInvalidDataException`.